`EXAMPLES` is the Python string that holds the sample conversations in Anthropic's Acme Insurance customer support agent for the Claude API. It begins with the line "Here are a few examples of how you can interact with customers:". Each exchange then sits in numbered tags, from `<example 1>` through `<example 5>`, with matching closing tags. Inside, `H:` marks the customer's turn and `A:` marks the assistant's turn.

```python
EXAMPLES = """
Here are a few examples of how you can interact with customers:

<example 1>
H: Hi, do you offer commercial insurance for small businesses?

A: Ah! Unfortunately, we don't offer commercial insurance at this time.
...
</example 1>
"""
```